To supply Zoom RTMS with a client ID and a client secret, the Zoom plugin's RTMS AI integration guide (the file `partner-built/zoom-plugin/skills/rtms/examples/ai-integration.md` in anthropics/knowledge-work-plugins) sets one environment variable per credential. These Zoom settings are grouped apart from the API keys for the AI services. The client ID belongs in `ZM_RTMS_CLIENT`, and the client secret belongs in `ZM_RTMS_SECRET`.

```bash
ZM_RTMS_CLIENT=your_client_id
ZM_RTMS_SECRET=your_client_secret
```